Lucía's provisioning job logs only status numbers. One morning a request to change a service account's workspace role shows 403, and the log tells her nothing more.

The response body holds the missing detail. The Claude API's Update Service Account Workspace Member endpoint (`POST /v1/organizations/workspaces/{workspace_id}/service_accounts/{service_account_id}`) lists one specific error code, `sandbox_egress_restricted`, which comes with HTTP status 403. The code is delivered as the value of `error.details.error_code` in the response body.

Since any method can also return the general HTTP errors, the status number alone does not confirm which error occurred. Lucía updates the job to parse the JSON body of failed responses and log `error.details.error_code` when it is present, so a `sandbox_egress_restricted` failure shows up under its own name.